**The continuation request in programmatic tool calling**

In programmatic tool calling on the Claude API, where Claude's code calls your tools from a code execution container (`code_execution_20260120` or later), a continuation request is the new Messages request that resumes paused code. It carries the full conversation history, including the assistant turn's `text`, `server_tool_use` and `tool_use` blocks with `caller`, plus a user message holding the tool result. In this Python SDK call, `assistant_blocks` is that assistant content and `tools` is the original tool list:

```python
response = client.messages.create(
    model="claude-opus-5-6",
    max_tokens=4096,
    container="container_xyz789",
    messages=[
        {"role": "user", "content": "Query customer purchase history from the last quarter and identify our top 5 customers by revenue"},
        {"role": "assistant", "content": assistant_blocks},
        {"role": "user", "content": [{
            "type": "tool_result",
            "tool_use_id": "toolu_def456",
            "content": '[{"customer_id": "C1", "revenue": 45000}]',
        }]},
    ],
    tools=tools,
)
```